# How to prepare Claude Code for a stream or screen recording

Two environment variables change what viewers of a Claude Code session see: `IS_DEMO` and `FORCE_HYPERLINK`. Setting them in the shell suits a recording, because a shell variable lasts only for that terminal session.

**Step 1: turn on demo mode.** With `IS_DEMO=1`, Claude Code removes your email address and organization name from the header and from the output of `/status`. It also skips onboarding.

**Step 2: decide how links should render.** Claude Code produces clickable links with OSC 8 terminal hyperlinks. If `FORCE_HYPERLINK` is unset, most links are clickable only when Claude Code detects that the terminal supports them. The footer badge for a PR or merge request and long sign-in URLs are exceptions, and they are links whether or not support is detected.

- If your terminal supports OSC 8 but Claude Code doesn't auto-detect it, set `FORCE_HYPERLINK=1` to get clickable links.
- If you want plain text everywhere, including the footer badge and long sign-in URLs, set the variable to `0`, `false`, `no`, or `off`.

On a version earlier than v2.1.314, write `0` for plain text. Those versions enabled hyperlinks when given `false`, `no`, or `off`.

**Step 3: launch.** On macOS, Linux, or WSL:

```bash
export IS_DEMO=1
export FORCE_HYPERLINK=0
claude
```

In Windows PowerShell:

```powershell
$env:IS_DEMO = "1"
$env:FORCE_HYPERLINK = "0"
claude
```

**Step 4: check before recording.** Run `/status` in the session and confirm that your email and organization name are absent from its output and from the header.